**Clearing Claude Desktop's operating system entries before removal**

Uninstalling Claude Desktop or deleting its folders can leave the app's entries in the operating system in place. For Claude Desktop on third-party (3P), preventing those leftovers takes a step earlier in the full reset, before any folder is removed. Every user has to quit the app and open it again after an administrator has set `disableDeepLinkRegistration` to `true`.